**Q: My worry with AI fraud tools is that they flag things nobody can trace back. How does Anthropic's Claude for Healthcare fraud-detection skill deal with that?**

It uses a citation gate. Every finding from the skill's deterministic detectors carries the id of the reference-data row that triggered it. If a finding can't cite its NCCI (National Correct Coding Initiative), PFS (Physician Fee Schedule), LCD (local coverage determination) or LEIE (List of Excluded Individuals/Entities) source row, the gate drops it before it ever reaches the model.

The skill's README also states that every dollar traces to a deterministic source row, and that every adjudication, meaning the model's judgment on a finding, cites the policy text it relied on.